# How to log tool outcomes and timings from Python Agent SDK hooks

To record how each tool call ended in an application built on the Python Agent SDK (`claude-agent-sdk`), handle two hook events. A hook is a callback that the SDK invokes at an event and supplies with an input dictionary.

1. Handle `PostToolUse` for calls that succeeded. Its input, `PostToolUseHookInput`, contains `tool_name` (the tool that ran), `tool_input` (the parameters it was given), `tool_response` (what came back, typed `Any`) and `tool_use_id`.
2. Handle `PostToolUseFailure` for executions that failed. Its input, `PostToolUseFailureHookInput`, contains `tool_name`, `tool_input` and `tool_use_id` too, along with `error`, a string with the failure's error message.
3. Read the timing with `.get()`. Both types can include `duration_ms`, an integer count of milliseconds that the tool spent executing, but the key is optional.
4. Note where the call came from. The optional strings `agent_id` and `agent_type` appear when the hook fires inside a subagent, giving its identifier and its type.

A helper that your callback can call with its input covers all four steps:

```python
def describe_outcome(hook_input: dict) -> str:
    if hook_input["hook_event_name"] == "PostToolUse":
        outcome = f"ok: {hook_input['tool_response']!r}"
    else:
        outcome = f"failed: {hook_input['error']}"

    ms = hook_input.get("duration_ms")
    timing = "time unknown" if ms is None else f"{ms} ms"
    agent = hook_input.get("agent_type", "no subagent reported")

    return (
        f"{hook_input['tool_use_id']} {hook_input['tool_name']} "
        f"[{agent}] {timing} {outcome}"
    )
```

The `!r` conversion is used because `tool_response` is declared as `Any`, so the helper should not assume that it is a string.